An analyst for a fitness-coaching app loads Claude API trace data into a reporting table and notices identical rows: the same model request, with the same token numbers, listed twice. Her daily totals are inflated as a result.

Claude's OpenTelemetry spans can arrive more than once, for example when a delivery is retried. A span is one step, such as a model request, and a trace is the full record of a request through the system. A repeated delivery describes the same step again.

She first checks whether the observability platform removes duplicates. If it doesn't, she counts each span once by the combination of its trace ID and span ID, and only then sums `gen_ai.usage.input_tokens` and `gen_ai.usage.output_tokens`. The trace ID alone is not enough, because a trace contains many distinct spans.